**Go constructors that stay in v2 with a shorter signature**

These five beta union constructors still exist in Claude Go SDK v2 (API version `2026-10-21`) and no longer take `type_`:

- `BetaManagedAgentsEventParamsOfUserToolConfirmation`
- `BetaManagedAgentsEventParamsOfUserDefineOutcome`
- `BetaManagedAgentsDeploymentInitialEventParamsOfUserDefineOutcome`
- `BetaManagedAgentsMultiagentRosterEntryParamsOfBetaManagedAgentsAgents`
- `BetaManagedAgentsMultiagentRosterEntryParamsOfBetaManagedAgentsAdvisors`

Each one has other arguments, which you keep passing. In the latest Go SDK version, the fourth and fifth names end in `Agent` and `Advisor`, without the final `s`.